A role that is inherited rather than handed out explains why some Claude Platform members can't be edited like others. Suppose an admin tries to drop an accountant from one workspace (a subdivision of the organization's API usage) or to switch the accountant to Workspace User. Neither action is possible as long as the accountant holds the organization `billing` role, though raising them to Workspace Admin is permitted. The accountant's automatic role comes from that organization role alone and is never assigned manually. Its name is Workspace Billing.